**Token maximums on an MCP tunnel in Claude Enterprise**

*I'm an Owner, and I create a one-day setup token whenever our engineers ask. I never clean them up because they expire anyway. Is there a cap I could run into?*

There is. Each MCP tunnel can have up to 20 setup tokens, which let the setup component manage certificate authorities. It can also have up to 20 connect tokens, which let tunnel clients connect and receive requests.

Expiry doesn't free a slot. A token keeps counting toward its maximum until someone revokes it, so your lapsed one-day tokens are still in the total. Revoke each setup token after setup, since a running install doesn't use it, and revoke old connect tokens once they've been replaced.